# Gateway sign-in through an external identity provider in Claude Desktop on 3P

Claude Desktop on 3P can sign users in to an inference gateway through an organization's own identity provider (IdP) over OpenID Connect (OIDC). The managed-configuration key for this is `inferenceGatewayOidc`, shown in the app as "Gateway SSO IdP (OIDC)". It is an object and has been available since version 1.6889.0. The token that the IdP issues to the user is passed to the gateway as the Bearer credential. The gateway must check that token's audience claim (`aud`); otherwise it accepts any token from the tenant.

The key is used with `inferenceCredentialKind` set to `interactive`. A gateway that runs its own sign-in and serves `<baseUrl>/.well-known/oauth-authorization-server` is different: for that gateway, `inferenceGatewayOidc` should be left unset.

One child attribute is required. `clientId` is a string holding the OAuth client ID of the desktop app registration at the IdP, which is a public client using PKCE. The IdP also needs a registered redirect URI, which depends on the flow chosen in `inferenceGatewayOidcAuthFlow`. For the `browser` flow it is `http://127.0.0.1:<port>/callback`, or `http://127.0.0.1/callback` for Microsoft Entra.

How the value reaches the device determines whether the user must consent. A value delivered by a bootstrap server applies only after the user approves it, unless machine-scoped device management set that server's address. The `trustBootstrapDelivery` key overrides this default. A value placed in an MDM profile, the local configuration file or the Enterprise Admin Console needs no approval.

`inferenceGatewayOidc` is deprecated. Its replacement is `inferenceIdpOidc` together with `inferenceCredentialKind: "external-idp"`, to be adopted once every desktop in the fleet runs a release that reads them. The original key will keep working, and no end date has been set.